**Q: `deniedModels` in Claude Desktop on 3P: exact match only?**

Not always. The `deniedModels` key (since version 20.10192.0), which turns models off in Claude Desktop on 3P (third-party), reads each string in one of four ways:

- `opus`, `sonnet`, `haiku`, or `fable` disables that whole family.
- `claude-opus-5-5` disables that version, with any date or provider prefix.
- `claude-opus-5` disables every 5.x version.
- Any other text disables only the model or deployment with exactly that name.

A deployment with a name of its own is also matched by its `behavesAs` value, the `inferenceModels` field that names the Claude model behind an ID the app cannot identify. The key does not cover the Microsoft 365 add-in, Claude Code in a terminal, or sub-agents where an SSH host starts Claude Code through its own launcher.